**Logging, proxying and browser launch in the MCP Inspector web backend**

To keep the MCP Inspector web backend's structured JSON-lines log in a file, put the path in `MCP_LOG_FILE`, and entries are appended to it. To send outbound MCP connections through a proxy, use the standard variables `HTTPS_PROXY`, `HTTP_PROXY` and `NO_PROXY`. To start the web client without a browser window appearing, set `MCP_AUTO_OPEN_ENABLED` to `false`. When that last variable is unset, the web client opens its UI at launch.